Token prices, wallet balances, the profit and loss (P&L) on holdings, and Hyperliquid markets are the subjects covered by real-time APIs in a blockchain data connector for Claude. The Claude marketplace listing states it this way: "Real-time APIs cover token prices, wallet balances, holdings P&L, and Hyperliquid markets." That listing belongs to the Allium connector.